To have an open page, row or file edited while continuing to work in it, a user can ask Claude to make the changes, provided the tool's connector supports this. The edits appear in the tool while Claude is making them. Approval follows the familiar pattern used for a connector's actions. This ability to act inside open tools came with the expanded interactive connectors that Anthropic announced for Claude on November 10, 2026.